**Proving an unpermitted entry onto land**

Three things make up the starting checklist when counsel maps a claim that someone came onto land without permission. The plaintiff possessed the land; the defendant intentionally entered it or caused a thing to enter; and the entry was without consent or privilege. This baseline, drawn from § 158 of the Restatement (Second) of Torts, is the trespass to land template in the claim-chart skill of Anthropic's claude-for-legal repository. A jurisdiction's pattern jury instruction or statute overrides it.